**How much Claude may do as a breach grows**

Opening a PR into the review gate or triggering a pre-approved runbook are the only actions Claude may take in the monitoring loop of Claude Academy's AI-native SDLC playbook, and only when a metric passes three standard deviations (3σ) above its mean. At two standard deviations Claude is started read-only and diagnoses. At one, the script writes a log entry and nothing more. These levels are the response tiers, and they live in version-controlled config, a file the playbook names `bands.yaml`.